The setup script for an online language-tutoring app keeps one Google Cloud identifier in its config: the project ID `acme-claude-storage`. The developer reuses it when registering a bucket with Anthropic's Admin API, and Anthropic refuses it.

That registration is for customer-owned storage in Enterprise Frontier Safeguards (beta), where a workspace's Sealed Safety Data is kept in your own bucket. It creates an External Storage, Anthropic's record of the bucket, and the field it needs is `project_number`. The value is the project's number, sent as a string; a project ID isn't accepted. The `type` for Google Cloud is `gcp`. In the Python SDK:

```python
client = anthropic.Anthropic()

storage = client.beta.organization.external_storage.create(
    display_name="Claude retention",
    provider_config={
        "type": "gcp",
        "project_number": "123456789012",
        "bucket_name": "acme-claude-retention",
        "region": "us-east5",
    },
)
```

The project ID is used later, when downloading and applying the Terraform file.